In the file for `warn-console-log`, an example rule of the hookify plugin in anthropics/claude-plugins-official, the markdown body below the YAML frontmatter is the message shown when the rule's pattern matches. It reads:

```markdown
🔍 **Console.log detected**

You're adding a console.log statement. Please consider:
- Is this for debugging or should it be proper logging?
- Will this ship to production?
- Should this use a logging library instead?
```

The message has the heading "Console.log detected", followed by three questions covering debugging versus proper logging, shipping to production, and using a logging library.